**When to nudge, and when to stop, in a museum guide**

Visitors ask a Claude-based museum guide about a painting, then wander to the next gallery. The developer wants the conversation to stay cheap to resume and needs a timetable for the background calls.

Those calls are keep-alive requests: the previous Messages API request replayed with `max_tokens` set to 0 and no `stream`, which renews Claude's 5-minute prompt cache. The cache's lifetime runs from the start of a request, so the end of the response is the wrong reference point. The first keep-alive request goes out within 4 minutes of the previous request's start, and another follows every 4 minutes.

For a question sent at 14:00 whose answer finishes at 14:01, that means refreshes by 14:04, then 14:08, then 14:12. The loop stops when the visitor's next turn arrives or the session ends.